A logistics company's Jira Cloud site has an extra field that the admins added to record which warehouse a ticket concerns. An operations analyst wants every ticket for one warehouse, but the field is not among the built-in search terms like `status` or `assignee`.

JQL, Jira's query language, can still filter on it. The jira-api skill in the claude-tag-plugins repository gives two ways to name a custom field in a clause: `cf[NNNNN]`, where `NNNNN` stands for the field's number, or the field's name in double quotes, `"Custom Field Name"`. If the field were named Warehouse, the query could take either form:

```
"Warehouse" = "North"
cf[NNNNN] = "North"
```

The same skill notes that a custom field's `id` is stable while its display name isn't, and that `/rest/api/3/field` returns the mapping between them.